"Confirm Migration Posture" is the fifth step of the Zoom Phone preflight runbook in the partner-built Zoom plugin for Claude. It contains one prohibition and two readiness checks. The prohibition reads, "Do not build new features on legacy v1 call logs." The checks are that webhook consumers are ready for `call_element` event names and fields, and that a field-mapping adapter exists for the old and new payload shapes.